Ines manages marketing for a watch retailer and knows exactly what she wants to launch: the product, the city and the daily spend. She is unsure whether she has to learn a special syntax to get it built.

With the Adspirer plugin from the Claude marketplace, users create campaigns by asking conversationally. One example prompt in Adspirer's listing states the campaign type, product, location and budget in a sentence:

```
Create a Google Performance Max campaign for luxury watches targeting New York with a $50/day budget
```

A second example targets a job role and an industry:

```
Set up a LinkedIn sponsored content campaign targeting CFOs in the finance industry.
```

Ines can follow the first pattern with her own details. Adspirer says its built-in best practices skill ensures users confirm before real money is spent.